**How would you import about 700 new ranges into our Claude IP allowlist when one request won't take them?**

In batches. A write to the Admin API's IP allowlist endpoint (beta) can make at most 450 changes, where each added range and each removed range counts as one; more returns 400 `ip_allowlist_too_many_changes`. Read the list, send up to 450 changes toward your target, then continue from the response. In the Python SDK, for additions only:

```python
import anthropic

client = anthropic.Anthropic()
new_ranges = [...]  # ranges not yet on the list

allowlist = client.beta.organization.ip_allowlist.retrieve()
for i in range(0, len(new_ranges), 450):
    allowlist = client.beta.organization.ip_allowlist.update(
        ip_ranges=list(allowlist.ip_ranges) + new_ranges[i : i + 450],
        ip_ranges_version=allowlist.ip_ranges_version,
    )
```

If you're also removing ranges, add replacements before removing what they replace. Every intermediate list takes effect, so each must keep your own address. The total list limit is 1,000 ranges.